A team building a website-refactoring agent has a sentence that encourages Claude Fable 5.1 to request unrelated files together. They disagree about where it goes in the loop and how often to send it.

On the Claude API, it goes in each time tool results are sent back, directly after the user message that carries them. The vehicle is a turn-scoped system message: a `role: "system"` entry that the API clears once a later user message exists. That keeps the nudge at the end of the current request while the model reads only the newest copy. In Python:

```python
BATCH_NUDGE = (
    "First privately list what you need next; then request every item "
    "that doesn't depend on another's result in this one response."
)
messages.append({"role": "user", "content": tool_results})
messages.append(
    {"role": "system", "content": BATCH_NUDGE, "clear_at": "next_user_message"}
)
```

This beta feature requires the header `mid-conversation-system-clear-at-2026-08-21`.